Grants or Programs, a page of the Claude Console located at https://platform.claude.com/settings/grants, holds the **Open Verification Portal** button. Clicking that button is how an admin begins accepting the Enterprise Frontier Safeguards (EFS) terms for Claude Platform on AWS or for Claude Models on Google Cloud (Anthropic managed). From there, the admin follows the terms-acceptance instructions written for whichever of those two platforms the company uses.